**`anthropic.com/role: sandbox` as an exclusion in DNS policies**

`anthropic.com/role: sandbox` is the label on the sandbox pods of self-hosted Claude Managed Agents on Kubernetes. Use it to carve sandboxes out of any network policy that gives all pods cluster DNS. The exclusion applies when `egress.mode` in `cma-values.yaml` is `closed` or `gateway`. Without it, the policy lets sandboxes perform lookups, and code in a sandbox can send data out inside them. Each policy of this kind needs the exclusion, not only one of them.